Museum audio-guide scripts have to meet a house checklist: under two minutes when read aloud, no jargon, one memorable detail per exhibit. The developer's current code asks the agent for a script, scores it in a separate step, pastes the complaints into a follow-up message and repeats by hand-written loop.

Claude Managed Agents offers an event for this pattern. Sending `user.define_outcome` to a session starts a rubric-graded iterate loop, meaning that the work is graded against a rubric (a set of criteria such as the museum's checklist) and iterated on. An ordinary `user.message` only sends a user message.

The event travels like any other session input: through `POST /v1/sessions/{id}/events`, or in the Python SDK as an object with the type `user.define_outcome` in the `events` list passed to `client.beta.sessions.events.send`.